**Bedrock or Agent Platform job fails to authenticate in GitLab**

Suppose a GitLab pipeline runs Claude Code through Amazon Bedrock or Google Cloud's Agent Platform and stops with an authentication error. In this beta integration, several things deserve a look:

* whether the region is right and the model is available
* whether the secret names are correct
* whether role impersonation is set up properly
* whether the federation setup, through which the job's token from GitLab is trusted, is correct

That last item is the OIDC/Workload Identity Federation (WIF) configuration.